**Finding plan files on disk**

When a plan from a Claude Agent SDK agent in plan mode (planning with no execution) shows up in neither the streamed text nor a captured Write tool call, a Markdown file under the user's home directory may hold it. The Python chief of staff notebook in the Claude Cookbook, from September 2025, looks for `*.md` files in what it calls Claude's internal plan directory. Its helper `extract_plan_from_claude_dir` expands the `~` to locate that folder, `~/.claude/plans`.

```python
claude_plans_dir = os.path.expanduser("~/.claude/plans")
if not os.path.exists(claude_plans_dir):
    return None, None
```